The `claude ultrareview` subcommand in Claude Code treats your running it as consent. That consent covers the billing and terms prompt, and also the whole-repository fallback, in which ultrareview (a research preview cloud code review) reviews every tracked file because no merge base exists. The run therefore doesn't pause to confirm either one. The consent counts only when you run the subcommand yourself. If Claude runs it for you, for example through the Bash tool, Claude Code refuses the whole-repository review.